**Turning off Multipath TCP for a runner behind the Agent Proxy**

Multipath TCP should be disabled on any Linux VM where a Claude Code runner runs directly and sends its traffic through the self-hosted Agent Proxy, a public beta feature. This is one of the kernel settings that go with the runner's nftables egress rule, so it belongs in the image, or the VM is rebooted ahead of the runner's start. The setting is stored in `/etc/sysctl.d/99-claude-runner-egress.conf`, and its key is `net.mptcp.enabled`:

```bash
echo 'net.mptcp.enabled = 0' | sudo tee /etc/sysctl.d/99-claude-runner-egress.conf
```